Two developers on Windows compare notes. One says an update fixed trouble with long Bash commands in Claude Code. The other, Oksana, works on her company's Team plan and saw no difference when she tried version 2.1.335.

Version 2.1.335 contained Bash fixes for long commands, path hints and the working folder. On Windows, Claude Code 2.1.336 (December 3, 2026) changed those three fixes to also apply on Team, Enterprise and API keys. Oksana gets them on her Team plan by moving to 2.1.336, and running `claude --version` shows which version she has.

If the command split does not suit her scripts, `disableWindowsBashCommandSplit` turns it off. That switch was described for the command split only, not for the path-hint or working-folder fixes.